A Python script at an elevator-maintenance firm needs one call that stops a fault-triage workspace from sending Claude's safety data to the firm's own Amazon S3 bucket. The Admin API's workspace update does this for customer-owned storage under Enterprise Frontier Safeguards (EFS), which is in beta on Claude Platform. The call passes the `efs-2026-10-01` beta:

```python
client = anthropic.Anthropic()

workspace = client.beta.organization.workspaces.update(
    "wrkspc_01JwQvzr7rXLA5AGx3HKfFUJ",
    inference_data_privacy={
        "safeguards_storage": {"type": "internal"},
        "human_review": {"type": "enabled"},
    },
    betas=["efs-2026-10-01"],
)
```

Type `internal` on `safeguards_storage` detaches the bucket from the workspace's Sealed Safety Data storage and takes the workspace off EFS. The second entry switches Anthropic Human Review back on. It is there because Anthropic might refuse a detach that leaves Anthropic Human Review off, so dropping it to shorten the script risks a refusal. If `transcripts_storage` names the same bucket, set it to type `internal` as well.